Pulpit AI, a tool for turning sermons into content, also offers pastors feedback on the sermons themselves. Anthropic's case study lists this feature as "Improved sermons" and describes it as AI-powered feedback provided with Claude. The suggestions can cover clearer introductions or future ideas. It sits alongside Pulpit AI's other Claude-based features, video clip selection and multi-format content.